**When Claude API savings make responses take longer**

Some reductions in Claude API spend are paid for in waiting time, which matters when a user is expecting a reply. A synchronous chat experience, for instance, cannot absorb a 24-hour processing window. Several cost levers add latency in exchange for a smaller bill, and three stand out: sending work to the asynchronous queue of the Batch API, having the model search for deferred tools through `tool_search` deferral (`defer_loading`), and making round-trips to code execution to extract or compute over files.